Selecting **Internal use** in Anthropic's Verification Portal declares that a cloud account supports assistants, coding help, or data analysis for you or your team. The portal can present this choice while you link an AWS account or a Google Cloud project, when it asks what the account is used for. The alternative answer is **Customer use**, which covers a product or service used by people outside your business.